A manufacturing plant manager has been told to "do something about AI" and is unsure whether outside firms only run classes or also help with planning and process changes. Section, an AI workforce transformation company that uses Claude, shows a broader scope. Anthropic's case study on the company says that in the two years after its early 2023 pivot from leadership training to AI upskilling, Section evolved to offer three kinds of help. It helps companies build their AI transformation plans. It upskills their workforce on AI. And it redesigns high-impact workflows so that they leverage AI. For the plant manager, that covers the plan, the people's skills, and the work processes themselves.